**Who decides when removing a supplier's name breaks the report**

A contract may require that the supplier be named, while in other cases a customer can be told only that a material supplier is implicated. Choosing between these belongs to the quality owner when stripping the supplier's identity would make section D4 of an 8D report unreadable. Claude's part is to flag the problem in the diff of redaction changes. The rule, "Do not redact into incoherence", comes from the root-cause-capa skill of Anthropic's Claude for Manufacturing plugin, which says the call is not the skill's to make.